**Staircase walk economics: additive cell count, modest savings on cheap evals**

The staircase walk, a monotone path through a grid of Claude model tiers and effort notches, evaluates roughly tiers + notches cells. A full grid needs tiers × notches. The cells left untested are in the expensive corner, so the cut in spending comes from the costliest runs. On an inexpensive eval that matters less: one measured program's entire grid cost about $20 all-in. In that situation the walk mostly provides a disciplined procedure that can be registered in advance, and the dollars saved are secondary.